To spend fewer tokens on thinking after a move to Claude Opus 5.6, turn the effort down, because the off switch is gone. This Python request is the old pattern on Claude Opus 5:

```python
client.messages.create(
    model="claude-opus-5",
    max_tokens=16000,
    thinking={"type": "disabled"},
    messages=[{"role": "user", "content": "..."}],
)
```

On the newer model that `thinking` value returns a 400 error. The migrated Messages API call removes the argument (type `"adaptive"` is also valid) and adds `output_config={"effort": "low"}`:

```python
client.messages.create(
    model="claude-opus-5-6",
    max_tokens=16000,
    output_config={"effort": "low"},
    messages=[{"role": "user", "content": "..."}],
)
```